`demand-received` is the skill in Anthropic's claude-for-legal litigation-legal plugin that triages an inbound demand letter, and sending a response is outside its scope. The skill stops at the triage decision. Drafts of a response are written in a different skill of the same plugin, `demand-draft`, so running `demand-received` on an incoming letter does not send anything to the party who made the demand.